**Calibrated abstention in math-olympiad**

Calibrated abstention is listed among the design points of math-olympiad, the Claude Code plugin in Anthropic's `claude-plugins-official` marketplace that solves competition math problems with adversarial verification. The term means that the plugin is designed to decline to present an answer it is not confident in. Per its README, it says "no confident solution" rather than bluff.